A CRM with an empty task list can still have a rich notes field, and task fields record what is due rather than what is true about a client relationship. Advisory firms (RIAs) also use them inconsistently. On those grounds, structured task and action-item fields are ruled out as inputs, while AI results, summaries and insights from a meeting-intelligence tool such as Zocks come first and the CRM's freeform notes come second. This is how the `/pre-meeting` skill in Anthropic's Claude for Financial Advisors plugin sources Relationship Signals in its prep document.